An operations lead at a small landscaping company keeps the firm's working life in Google Docs: standard operating procedures for crews, reusable templates, notes from Monday meetings and reports for clients. She wants help with these recurring documents from Claude and would prefer one package over a separate tool for each job.

Google Docs Skills - Automations.app fits that need. It is a plugin in the Claude marketplace, made by Automations.app, and it bundles 12 Google Docs skills. They cover briefs, SOPs (standard operating procedures), templates, meeting notes, client reports, tabs, review, sharing, accessibility, and read-only Docs API planning. Her procedures, templates, meeting notes and client reports all fall within that list. To get the plugin, she opens its marketplace listing and uses the "Add to Claude" button, which opens in a new tab.